**Retrospective: why the Friday demo of Claude slipped to Monday**

*What we planned.* Our team wanted to show stakeholders Claude answering a live question through Claude for Foundation Models, the Swift package that plugs Claude into Apple's Foundation Models framework. To avoid writing any code, we chose the package repository's sample, `Examples/ClaudeExample`. It is a command-line target that streams one chat turn to the terminal, and its `--search` flag enables server-side web search for that turn.

*First obstacle: the laptop.* The presenter's Mac had not been moved to the beta operating system. The sample requires a macOS 27 host. More broadly, the package needs iOS 27, macOS 27, visionOS 27 or watchOS 27, because those releases are the ones whose Foundation Models framework supports server-side language models. The matching toolchain is Xcode 27. All of these are betas.

*Second obstacle: the account.* While preparing a second machine, we noticed that our new Anthropic organization had neither credits nor a payment method. Usage through the package is billed to the organization's Anthropic account at standard API pricing, so an available credit balance or an active billing method has to be in place.

*What we changed.*

1. One Mac now runs macOS 27 and Xcode 27 and is reserved for demos.
2. Finance activated a billing method on the Anthropic account.
3. We rehearse the day before every demo. The package is in beta on the Claude API and targets the server-side language model API that arrived with the OS 27 betas. APIs might change during that period, so a run that worked last month is worth repeating.

On Monday the sample ran twice, once plain and once with `--search`.